An after-school care director at YMCA South Australia has drafted a document on the hazards at her site and wants to know whether its safeguards are specific enough before she finalizes it.

The organization built a Claude skill for this. IT Manager Regan Marshall explained that Children's Services has a handful of risk assessments per site, all of which must meet specific criteria from legislation while including details tailored to the physical location. Given a bit of context and a few examples, the skill reads the draft risk assessment, compares it to the legislation, and determines whether the controls are specific enough to that site. It does not return a risk assessment. It provides coaching questions that address the gaps. "The director of the site still needs to do all the work; they have just been provided direction," Marshall said.